An assignment clause can transfer only rights that exist, which creates a problem when a contractor produces substantial portions of the deliverables with AI: the copyright status of those portions is uncertain. Two authorities are cited for the concern, *Thaler v. Perlmutter* and the 2023 AI registration guidance from the Copyright Office, which suggest that works lacking any human authorship may not be copyrightable. The boundaries are described as unclear and still evolving. This reasoning appears in `ip-clause-review`, a skill in the `ip-legal` plugin of Anthropic's claude-for-legal repository.